**Q: What can I actually manage with the Anthropic Terraform provider?**

Two groups of things. The first is resources in your Anthropic organization, such as workspaces and service accounts. The second is Claude Managed Agents resources, such as agents, environments, and vaults. The provider lets you manage both groups as code.

Its repository on GitHub is `anthropics/terraform-provider-anthropic`. The Terraform Registry has a reference page for every resource and data source that the provider offers, and the Claude Platform docs have a guided setup. The provider is in public beta, so Anthropic warns that later development may bring breaking changes.